A genealogy research assistant has been pinned to `claude-sonnet-4-6` since launch. Its maintainer wants to condense old family-tree discussion while leaving the newest exchanges verbatim, and wonders whether that forces a model change.

On the Claude API it does not. Keep-tail compaction, which summarizes older turns and sends recent ones after the summary word for word, is in beta (header `compact-2026-09-04`) and supports that model. The full list by family:

- Fable: `claude-fable-5-2`, `claude-fable-5-1`, `claude-fable-5`
- Mythos: `claude-mythos-5-2`, `claude-mythos-5-1`, `claude-mythos-5`, `claude-mythos-preview`
- Opus: `claude-opus-5-6`, `claude-opus-5-5`, `claude-opus-5`, `claude-opus-4-8`, `claude-opus-4-7`, `claude-opus-4-6`
- Sonnet: `claude-sonnet-5-6`, `claude-sonnet-5-5`, `claude-sonnet-5`, `claude-sonnet-4-6`
- Haiku: `claude-haiku-5-5`

All eighteen are available for this feature through the Messages API on the Claude API. Amazon Bedrock and Amazon Bedrock (bedrock-runtime) each cover a smaller set, so a move to either needs a fresh check of the model.